# The Directory Side of the Claude Compliance API

The Compliance API includes a family of endpoints that describe how a Claude Enterprise organization is structured. These directory endpoints return the organizations linked under a parent organization, the users who belong to each one, and the roles that each one defines. They also return groups and group members, whether those groups come from role-based access control (RBAC) or were provisioned through SCIM (System for Cross-domain Identity Management). Common uses are seeding eDiscovery user lists, feeding reporting dashboards, and checking group membership against an external system of record.

A companion endpoint, effective settings, answers a different question. The directory says who and what exists, while effective settings reports which data-privacy, security, and capability settings are actually in force for a single organization.

Access depends on the credential. These endpoints accept one key type, the Compliance Access Key, which starts with `sk-ant-api01-...`. It is created in claude.ai, or at admin.claude.com when the parent organization is enrolled in Centralized Management. An Admin API key (`sk-ant-admin01-...`) gets a 403 Forbidden response.

The key's scopes decide which endpoints it can call:

| Endpoints | Required scope |
| --- | --- |
| Users, user preferences (beta, Claude Enterprise organizations only), group members | `read:compliance_user_data` |
| The other directory endpoints and effective settings | `read:compliance_org_data` |

A key intended for directory enumeration should be created with both scopes. One such key is enough for a whole tree of organizations: when it covers the parent organization, it returns data from every linked organization beneath that parent.